To get the Claude Desktop app running against your own inference provider, begin with the devices: look at the system requirements, then confirm device readiness. Next comes preparing the provider, followed by allowing network access and delivering a configuration that points the app to that provider. Installation on users' devices and verification of the deployment come last. A trial on one machine is possible ahead of the wider rollout. These five steps produce a deployment of Claude Desktop on third-party (3P).